**Outbound traffic goes through `proxy.example.corp:3128`: what does the MCP tunnel need?**

Say an organization's forward proxy listens at `proxy.example.corp` on port 3128, and an engineer is deploying a Claude Enterprise MCP tunnel on a Linux host with Docker Compose. The engineer writes the address with an `http://` scheme, giving `http://proxy.example.corp:3128`, and passes it to both the setup component and the tunnel client. The environment variable that holds it is `HTTPS_PROXY`. `HTTP_PROXY` stays unset. A network that has no forward proxy needs none of this.